Two screens are planned for a stock-photo agency's captioning console: an export that dumps every Claude message batch, and a browser that shows a chunk at a time with a "More" button. The C# developer wonders whether one listing call can feed both. It can, because the Anthropic C# SDK reads paginated lists, such as the result of `client.Messages.Batches.List`, in two ways.

Auto-pagination suits the export. The `Paginate` method goes item by item across all pages and fetches more pages as needed, so the code never deals with page boundaries.

Manual pagination suits the browser. The `Items` property holds the current page's results, the `HasNext` method reports whether another page exists, and the `Next` method requests it. The screen can show "More" when `HasNext` returns true and call `Next` on click.